A business analyst trying to explain to his director why projects start slowly keeps pointing at the document that spells out what the project must deliver, which takes ages to finalize. Jon Blackwell, Manager of Business Systems at HubSpot, described that bottleneck in Anthropic's Q&A on Claude Cowork. Before Cowork, Blackwell said, writing a Business Requirements Document (BRD) was the part of every project that nobody looked forward to, and the process was the same every time. It involved reviewing handwritten notes, comparing versions across the team, and coordinating reviews before anything could be finalized. Blackwell put the cost at days or weeks of overhead before the real work could begin. Blackwell's team now uses Cowork, which lets Claude work with local files and complete tasks autonomously, to have a first draft ready before kickoff.